# Three Sets of Scope Names in Zoom Whiteboard MCP Compared

A scope is a named permission carried by an OAuth access token. Anyone connecting to Zoom Whiteboard MCP, the Model Context Protocol (MCP) server for Zoom whiteboards, may meet scope names in three places. The Zoom plugin, a partner-built Claude plugin in anthropics/knowledge-work-plugins, records all three in its Whiteboard MCP reference.

| Where the names appear | Scopes |
|---|---|
| Advertised as supported in the protected-resource metadata | `whiteboard:write:whiteboard`, `whiteboard:read:list_whiteboards`, `whiteboard:read:whiteboard` |
| Included in the required user OAuth scope set | `whiteboard:read:list_whiteboards`, `whiteboard:read:whiteboard` |
| Named in one possible Server-to-Server (S2S) OAuth error | `whiteboard:read:admin`, `whiteboard:read` |

The first two rows overlap. Both read scopes that user OAuth requires for the tools `list_whiteboards` and `get_a_whiteboard` were among the three that the metadata advertised, and the remaining advertised scope was `whiteboard:write:whiteboard`.

The third row matches neither of the others. Its names come from a runtime error that can appear when an S2S token lacks the expected scopes:

```text
Invalid access token, does not contain scopes:[whiteboard:read:admin,whiteboard:read]
```

Neither `whiteboard:read:admin` nor `whiteboard:read` was in the list that the metadata advertised.

On the practical choice between the two authentication models, the plugin's reference gives an order. User OAuth comes first for Whiteboard MCP. S2S OAuth should be relied on only after the developer has confirmed that the app can both mint a token and execute tools with the required Whiteboard scopes.